`claude_artifact_partner_send_requested` (object name `ClaudeArtifactPartnerSendRequested`) is an activity type returned by Anthropic's Compliance API at `GET /v1/compliance/activities`. It records that a member used "Send to" on a Claude artifact to ask Claude to make a copy in a partner application. The activity covers the request itself, whether or not Claude made the copy. These requests are reported by the member's Claude app, and some may not be recorded.